**Q: I'm new to patent work and my supervisor wants me to dig into individual applications. What could I actually look at with the IP Author plugin for Claude, and can I take anything away with me?**

With IP Author, a patent search and analysis plugin listed in the Claude marketplace, you can inspect five things about an application: its file wrapper (the record of its prosecution), claims, citations, specification and response arguments. The plugin also lets you compare examiners, and its tool list includes one named `examiner_compare`. As for taking material away, IP Author can prepare downloadable research artifacts. The listing describes the plugin's output as research support, to be reviewed by qualified counsel, and says it is not a legal opinion.